**Testing a changed assumption across a whole workbook**

To see which teams are hit hardest if attrition rises from 10% to 15%, an HR planner needs the headcount model recalculated and the differences laid out per department. A Claude Academy tutorial shows a plain-language request for that change yielding an updated model plus a before/after comparison for each department. The tool doing the work is Claude for Excel, a sidebar on every paid plan that takes a new assumption and reports its effect on departments, totals and dependent calculations.